Anthropic's hiring-screener skill, part of the small-business plugin, tells Claude not to send candidate replies until the business owner approves them. The reason is that a rejection sent to someone who was supposed to get an interview cannot be recalled. Claude is to present the batch grouped by type: interview invites, holds, declines, and question emails for "cannot-assess" candidates, whose resumes lacked a needed fact. Grouping makes approval a single decision, and that decision still belongs to the owner.